**Inventory notice about former members' shared items**

The Inventory tab of Plugins & skills in Organization settings, called the Plugins page in the Library layout, lists a Claude Team or Enterprise organization's plugins and skills and who can use each one. It also shows a notice with the number of former members who still share items. The notice exists because items that a person shared keep working for their recipients after that person leaves the organization.